**Worked example: porting a startup diagnostics class to Anthropic Java SDK v3**

A service that calls Claude prints a short configuration report at startup. The report code was written for Java SDK v2, where an absent value came back as `null`. Version 3, the release for API version `2026-10-21`, returns an `Optional` from these getters instead.

**Step 1: credentials.** The report says whether an `AnthropicBackend` holds a key.

```java
// v2
String apiKey = backend.apiKey();
if (apiKey != null) {}

// v3
Optional<String> apiKey = backend.apiKey();
if (apiKey.isPresent()) {}
```

`authToken()` on `AnthropicBackend` gets the same rewrite; in v2 both were `null` when the backend had no credential of that kind. On `BedrockBackend`, `apiKey()` and `awsCredentialsProvider()` now return an `Optional` too. Lines that read `apiKey()` from `AwsBackend` or `BedrockMantleBackend` need no edit, because those already returned one.

**Step 2: files and request details.** The report also lists `McpResourceFile` objects.

```java
// v2
String filename = file.filename();
if (filename != null) {}

// v3
Optional<String> filename = file.filename();
if (filename.isPresent()) {}
```

The method names stay the same here, and also for `mimeType()` on `McpResourceFile`, `detail()` on `CredentialSource`, and `body()` on `HttpRequest`. Only the return type differs.

**Step 3: renamed getters.** Six methods changed both name and return type. For a `FoundryBackend`:

```java
// v2
String resource = backend.getResource();

// v3
Optional<String> resource = backend.resource();
```

On `RequestOptions`, `getResponseValidation()`, `getTimeout()`, `getFollowRedirects()`, `getFallbackState()`, and `getOpenTelemetry()` are now `responseValidation()`, `timeout()`, `followRedirects()`, `fallbackState()`, and `openTelemetry()`, each returning an `Optional`.